**Purged at archive, or recoverable for a while?**

Hosted Claude Managed Agents purges secrets when a vault or credential is archived. A server that you run yourself can leave a deleted secret recoverable up to the end of a recovery period, if that secret lives in AWS Secrets Manager or Azure Key Vault. Secrets live there when you've set up the optional secret manager feature, which the hosted service doesn't offer and which holds the secrets of new vault credentials in place of the database.